**Pulling figures from an email into a spreadsheet**

Someone who wants Claude to move figures from an email thread into an open Excel model should first open that email in Outlook. A message or calendar event that isn't open cannot be read or written, because Claude works only with the email or event currently open there. The restriction is one of the current limitations of cross-app mode in the Claude for M365 add-ins, which runs on paid Claude plans with a direct Claude sign-in and not through Bedrock, Vertex AI, Microsoft Foundry, or an LLM gateway.